Client-side fallback on Claude Platform is provided as middleware in the SDKs, and it is one way of falling back after a refusal. The middleware has names and options in each SDK, and it follows its own retry rules. It also differs by language. The Client-side fallback reference lists the names, options, retry rules, and language differences.